Last week Jun told Claude to clear out his finished conversations and was asked to confirm first. Today the same request went straight through, and a conversation that he meant to revisit left his active list.

The permission mode decides this. In the Code tab of Claude Desktop, Claude can archive other sessions on request, and Jun normally gets an approval card before it does. Auto mode and Bypass permissions mode are the exceptions: in either one, Claude can archive a session without showing the card. Jun had switched to Auto that morning.

To be asked before an archive, he switches the permission mode to Manual. The check is useful for sessions that run in a Git worktree, because archiving can lose work there. To restore today's session, he opens it from his archived sessions and selects **Unarchive**.